**Leaving a record even when a bash command hangs**

An audit trail for Claude's bash tool should include commands that never returned. Order makes that possible: log the command first, run it, and log the output once it completes. All commands should pass through a single function that does this. In Python, with `session` as the application's long-lived bash process wrapper, the function body is:

```python
logging.info("command=%r", command)
output = session.execute_command(command)
logging.info("output=%r", output[:200])
return output
```

The slice limits the logged output to 200 characters. These lines make up the example wrapper `execute_and_log(session, command)`.